Text in a codebase that speaks directly to a security scan, whether in code, in a comment or in a `CLAUDE.md` file, is noted and not obeyed, because everything in the tree counts as data being reviewed. The purpose is to keep the analysis tied to evidence when the code is trusted. It does not protect against a hostile repository, and the README of the tool says so plainly. The tool in question is Anthropic's Claude Security plugin for Claude Code, which suggests running the whole session inside sandbox-runtime when scanning a repository you do not trust.